A fishing-forecast app's Python backend runs in three places, and its developer wrote a helper that parses config files to find the AWS region before calling Claude on Amazon Bedrock. The Anthropic Python SDK already does that lookup.

When `AnthropicBedrock` is created without `aws_region`, it tries these sources in order:

1. The `AWS_REGION` / `AWS_DEFAULT_REGION` environment variables.
2. The region set for the boto3 session or AWS profile, which includes `~/.aws/config`.

If neither step yields a region, the SDK raises `ValueError`. It doesn't choose a fallback region. The helper can be deleted as long as every environment provides one of those sources. For a machine that provides none, name the region in code:

```python
from anthropic import AnthropicBedrock

client = AnthropicBedrock(aws_region="us-west-2")
```

The region determines where the `bedrock-runtime` request is made.